A veteran call center supervisor hears that his company may adopt AI agents and asks two questions: will people still have a role, and will checking the agent's work be tedious?

Anthropic's case study on Chatbase, a support platform that uses Claude, shows how one vendor approached both. At the time of the case study, Chatbase was streamlining its human-in-the-loop approach, in which a person oversees what the AI does, through simple one-click confirmations. It was also developing more sophisticated ways to evaluate and optimize AI interactions through its collaboration with Anthropic. Founder Yasser Elsaid explained why people remain essential: "You need humans for the human aspect. Customers want to know there is a human on the other side they can reach if they need to."